Both Google Cloud offerings of Claude, the Anthropic managed one and the Google managed one, can summarize older context automatically once a request reaches a token threshold. So can the Claude API, Microsoft Foundry, Claude Platform on AWS, Amazon Bedrock and Amazon Bedrock (bedrock-runtime). The capability is threshold compaction, and its status is beta on every one of these platforms.